**Lecture notes: the principle of not making Claude wait needlessly**

Much of Anthropic's example Python loop for async tools on the Claude Messages API follows from one question: can this response be answered now? The program, adapted from the tutorial "Build an async tool loop", has a slow `run_tests` tool, quick tools, and the declared wait tool, `wait`, which Claude calls when it has nothing to do or say until a result arrives.

Most responses get an instant reply. A `run_tests` call starts the tests and receives a `tool_result` with `status: "running"`. A quick tool call receives its final result, even in the middle of a test run. A lone `wait` receives an answer straight away when no call is running, as there is nothing to wait for. A response that pairs `wait` with another tool also gets all its answers straight away; sitting on the wait call would delay the other tool's first result. In each of these replies, late results (later results for calls that were running) that happen to be ready share the message.

Only one tool-calling response is delayed: `wait` alone while a call runs. The program leaves it unanswered until a running call finishes or the time limit passes, then sends the wait answer with the late results in a single message.

Some responses get no reply. One that stops for a reason other than calling tools or ending the turn, `max_tokens` being an example, ends the loop and is kept out of `messages`.

A failed request is treated more gently. The client retries it as many as 10 times, against an SDK default of 2, so a short API overload doesn't end the loop while a call runs.